**Q: I'm about to try the claude-for-legal IP Counsel Plugin for the first time. What happens at setup, and should I have anything ready?**

On first use the plugin runs a cold-start interview, a conversation of ten to fifteen minutes about how your practice actually works. It covers your practice area mix, jurisdiction footprint, enforcement posture, approval matrix and escalation triggers. This command starts it, and also re-runs it later:

```
/ip-legal:cold-start-interview
```

After the questions, it asks for your portfolio list, brand guidelines, cease-and-desist (C&D) templates, enforcement playbook and open source (OSS) policy. Bring whichever of those you have. The plugin extracts the information from them so that you don't have to re-type it.